Shopify, in the `month-end-prep` skill of Anthropic's small-business plugin, is handled as a first-class leg of the month-end close. That leg is settlement reconciliation, meaning that Shopify's settlements are checked against the accounting ledger. The skill gives its reason: Shopify orders, payouts and fees each land differently, and this is a common origin of unexplained gaps. The mapping for Shopify is in the skill's `reference/v2_sources.md` file.